The Celigo connector for Claude includes a group of tools for flows, flow runs and flow errors on Celigo's automation platform. They are `list_flows`, `list_flow_runs`, `list_flow_errors`, `get_flow_error_retry_data` and `cancel_flow_run`. Alongside them, the connector's Claude marketplace listing names `list_current_jobs` and `list_execution_logs`, two further listing tools for current jobs and execution logs.